**Q: My Claude Enterprise MCP tunnel on Docker Compose involved two tokens, and I've mixed them up. Which one has to stick around?**

The connect token stays. It lives in `data/connect-token`, and the running stack uses it to authenticate with Anthropic. The setup token exists so that the setup component can add its certificate authority (CA) to the tunnel through the tunnel certificate API, which is in beta. Once setup passes, neither the running install nor its certificate renewals use that token.

So if you chose the **Setup token** option, have an Owner revoke it right after setup succeeds. Up to the moment it's revoked or expires, whoever holds it can add a CA to the tunnel or revoke one.